# Lead Follow-Up for GoHighLevel: What the Plugin Is

Lead Follow-Up for GoHighLevel is a plugin from MakeBox that appears in the Claude marketplace. It works on leads, meaning prospective customers, kept in GoHighLevel. Its central job has three steps. It shows which leads are waiting for an answer, it drafts a ready SMS or email for each of them, and it sends only the messages that the user approves. A draft that the user does not approve is not sent.

Drafting replies is one part of what the plugin does. It also finds leads that went quiet, sets follow-up reminders and shows who replied.

## What is included

The plugin contains one connector and six skills. The connector is named Makebox Ghl, and it connects to `mcp.makebox.ai`. Each skill covers one kind of task and carries a short description of what it does and when to use it. The six skills are:

1. `check-follow-up-results`
2. `find-waiting-leads`
3. `more-gohighlevel-tools`
4. `revive-quiet-leads`
5. `set-follow-up-reminders`
6. `write-follow-ups`

Five of these names match the follow-up work described above. Leads awaiting a response belong to `find-waiting-leads`, and drafting and approved sending belong to `write-follow-ups`. Leads that went quiet are handled by `revive-quiet-leads`, reminders by `set-follow-up-reminders`, and the question of who replied by `check-follow-up-results`. The remaining skill, `more-gohighlevel-tools`, is for the parts of GoHighLevel that lie outside lead follow-up.